An organization that reaches its memory-store cap while a dream's pipeline provisions working storage sees `memory_store_org_limit_exceeded`. Dreams are the Claude Managed Agents feature, in research preview, that reorganizes agent memory. A pipeline that runs past its runtime budget is reported as `timeout`, and a failure with no specific classification is labeled `internal_error`. These strings are found in `error.type`, and handling code can meet unlisted ones because the published set of dream errors is not exhaustive.